Bulleted lists, numbered lists and quotes can all be formatted in a chat message sent through Zoom's Meeting SDK for Windows. Each format takes only a start and an end position, with no attributes argument. The partner-built Zoom plugin's chat example names the calls: bullets come from `SetBulletedList`, numbering from `SetNumberedList`, and quote style from `SetQuotePosition`. An app makes these calls on the chat message builder, whose interface is `IChatMsgInfoBuilder`.

```cpp
builder->SetBulletedList(start, end);
builder->SetNumberedList(start, end);
builder->SetQuotePosition(start, end);
```